**Telling Claude what extra functionality is available**

To let Claude draw on a function that runs on the developer's own server, such as a weather lookup, the request has to carry two things. One is the user's message. The other is a description of the extra functionality being offered to Claude. That description is the tool schema, and sending it alongside the message is how tool use with Claude begins.